**`managed-agents-2026-04-01` in Archive Session requests**

`managed-agents-2026-04-01` is the value that the example requests for the Managed Agents Archive Session endpoint (`POST /v1/sessions/{session_id}/archive`, beta) put in the `anthropic-beta` header. Those requests pair it with `anthropic-version: 2026-10-21`. Both values are the same in the curl examples for the Claude API, for Claude Platform on AWS, and for Google Cloud (Anthropic managed).

```bash
-H 'anthropic-version: 2026-10-21' \
-H 'anthropic-beta: managed-agents-2026-04-01'
```